A librarian, Mrs. Banerjee, keeps a homemade catalog search app on an office computer. Her nephew wrote a test for it, but she can't tell which element each line targets, and the test sometimes checks for results before they appear.

Two best practices in the webapp-testing skill address these complaints. The skill is in Anthropic's anthropics/skills repository and guides Claude in testing local web applications with Playwright.

The first concerns selectors, the patterns that locate elements on a page. The skill recommends descriptive ones and lists four kinds: `text=`, `role=`, CSS selectors or IDs.

The second concerns timing. The skill says to add appropriate waits and names two calls for that, `page.wait_for_selector()` and `page.wait_for_timeout()`. A revised catalog test would point at elements with descriptive selectors and put one of these waits ahead of the results check.